A field technician, Owen Park, was asked to try Claude Desktop with Claude for Government on one Windows test machine before any wider rollout. He ran the installer from a standard user account, and he had already decided that seeing a claude.ai login would mean he had downloaded the wrong build.

Both assumptions need correcting. The Windows installer for Claude Desktop registers a Windows system service, so it has to run as a local administrator. And a fresh, unconfigured install does show the claude.ai sign-in screen; that is expected at this stage.

The first step of single-machine setup is therefore to install the app, open it, and leave it on that screen without signing in. From there, Owen enables developer mode and enters the address that points the app at Claude for Government.